**Q: Cloud sandbox or self-hosted sandbox for a Claude Managed Agents project? What's the deciding factor?**

Decide by where the tools should run. Self-hosted sandboxes (beta) move tool execution out of Anthropic-managed cloud sandboxes and into infrastructure you control, so tool execution, files and network egress stay with you. Pick them when that placement is what you want.

Know the boundary before choosing: Anthropic still runs the agent, and tool inputs and outputs still travel to Managed Agents on Anthropic's side so the model can act on them. Only the sandbox moves. If your goal is to run the whole Managed Agents service on your own infrastructure, a self-hosted sandbox is the wrong option, and the one to look at is self-hosted Claude Managed Agents.